`client.organization.federation.rules.list()` in the Anthropic Python SDK returns an organization's Workload Identity Federation (WIF) federation rules, the bindings between issuers and service accounts. An optional `issuer_id` argument filters the results by issuer. Its companion `client.organization.federation.rules.archive()` takes a rule ID (`fdrl_...`) and returns the rule, including `id` and `archived_at`. Both need an `org:admin` OAuth token.

```python
client = anthropic.Anthropic()

rules = client.organization.federation.rules.list(
    issuer_id="fdis_01ABCDEFabcdef0123456789XY"
)
for rule in rules:
    print(f"{rule.id}: {rule.name}")

rule = client.organization.federation.rules.archive("fdrl_01ABCDEFabcdef0123456789XY")
print(f"id: {rule.id}")
print(f"archived_at: {rule.archived_at}")
```